Capacity issues in Claude occur when Claude's infrastructure experiences high demand system-wide. While capacity is constrained, a person chatting with Claude may see this message: "Due to unexpected capacity constraints, Claude is unable to respond to your message. Please try again soon." The cause is demand across the whole system, which distinguishes it from a usage limit tied to the person's own plan.